A product lead hopes that giving a small model an expert to phone will deliver top accuracy at a small-model price. The Claude API advisor tool (beta flag `advisor-tool-2026-03-01`) provides that arrangement, with a cheap driver model consulting a more capable advisor, but measured results were mixed.

In the ten-claim eval of the Claude Cookbook cost optimization guide (August 9, 2026), an Opus advisor raised the Haiku driver to 9/10 and 7/10, up from 7/10 and 4/10 alone. Cost per task rose from about $0.02 to $0.1266 and $0.0952. A Sonnet driver at low effort with the same advisor scored 8/10 twice, no better than its 9/10 and 8/10 alone. Neither pairing reached the 10/10 bar that Sonnet at medium effort held without an advisor for about $0.05 per task. The lead should measure both accuracy and cost before adopting the pattern.